Staff at an insurer keep asking their Claude Enterprise administrator, Kofi, to link Claude to the company's other tools, let it search across company content, let it act in the browser and give it reusable task packages. The organization has accepted Anthropic's Business Associate Agreement (BAA), and Kofi wants to label each request correctly before he answers.

None of the four falls under the agreement. For MCPs/Connectors, Enterprise Search ("Ask Your Org") and Claude in Chrome, the third-party data flows are not covered by Anthropic's BAA. Skills are available in Claude Enterprise but not covered under the BAA. Kofi marks all four as outside coverage in his internal guide. He lists Chat, Voice, Web search and Research separately, since those core chat features are eligible once the Primary Owner has activated HIPAA compliance and accepted the BAA.